**`federation.rules.create(...)`: seven keyword arguments (Python)**

`client.beta.organization.federation.rules.create(...)` adds a workload identity federation rule through the Claude Admin API. It takes `name`, `issuer_id`, `match`, `target`, `workspace_id`, `oauth_scope` and `token_lifetime_seconds`, and it requires an `org:admin` OAuth token. In this GitHub Actions example, `issuer` and `sa` are the issuer and service account created beforehand. Protect main, because any job started by a push to it matches.

```python
client.beta.organization.federation.rules.create(
    name="gha-deploy",
    issuer_id=issuer.id,
    match={"audience": "https://api.anthropic.com",
           "claims": {"repository_id": "<repo-id>", "repository_owner_id": "<owner-id>",
                      "ref": "refs/heads/main", "event_name": "push"}},
    target={"type": "service_account", "service_account_id": sa.id},
    workspace_id="wrkspc_...",
    oauth_scope="workspace:developer",
    token_lifetime_seconds=600,
)
```